**Pointing an example MCP server at your authorization server**

To connect one of the Model Context Protocol (MCP) authorization example servers (protocol version 2026-07-28) to your own token issuer, you need two things: the URL of the authorization server's metadata, and the `issuer` string inside that metadata, copied exactly. In the TypeScript and Python examples, the URL goes into `METADATA_URL` and the issuer string into `ISSUER`. C# spells them `metadataUrl` and `issuer`. The Python placeholders to replace look like this:

```python
ISSUER = "https://auth.example.com"
METADATA_URL = "https://auth.example.com/.well-known/oauth-authorization-server"
```